Henrik, a designer, has paused an agent partway through building a web app and wants to click around in the result in his browser.

With the Autonomous Coding Agent Demo from Anthropic's claude-quickstarts repository, the generated application can be run after the agent completes or pauses. Henrik changes into the application's folder, which is `generations/my_project` in the README's example, and runs the setup script that the agent created:

```bash
cd generations/my_project
./init.sh
```

He can also start it manually. These commands are typical for Node.js apps:

```bash
npm install
npm run dev
```

The application is typically available at `http://localhost:3000` or similar. That address is not guaranteed, so if nothing loads there, Henrik checks the agent's output or `init.sh` for the exact URL.